**Q: Token Weather is described as a "live forecast" of the context window, so the number should tick up while Claude is still working through my request, right?**

No. Token Weather, the Claude Code mod from anthropics/claude-code-playground, updates its band above the prompt once per turn, not during a turn. While a turn is in progress, the band keeps the previous reading.

The hooks explain the timing. The mod takes a first reading on `session.start`, so the band shows before the first turn. After that, it takes a reading on `turn.complete`, following each main-loop turn, by calling `$.session.usage()`. Subagent turns are skipped. If Claude reads several large files in one turn, the increase shows up in the band after that turn finishes.